Managing Trello to-dos from a conversation with Claude, with no switching between tabs, is the purpose of the Trello MCP server once it has been configured. Through that server, Claude responds to natural-language requests by interacting with the user's boards, cards and tasks in Trello. The Claude marketplace presents it at claude.com/marketplace/plugins/trello, where the entry is named Trello and carries the tagline "Get things done in Trello".